A platform lead is tired of answering the same question from teammates whose Claude Desktop connections time out on the way through the company's gateway server. He wants one block they can copy and adapt.

For a Claude Desktop SSH connection through a jump host, the intermediate machine on the route, an entry in `~/.ssh/config` on the user's computer can look like this:

```text
Host devbox
  HostName devbox.internal.example.com
  User alice
  ProxyJump bastion.example.com
  ConnectTimeout 120
```

The entry is named `devbox`, logs in as `alice` to `devbox.internal.example.com`, passes through `bastion.example.com`, and sets a 120-second timeout. That clears the requirement of more than 90 seconds for jump host connections; time spent waiting at the jump host, such as for a phone approval, should be added. The entry stays above any `Host *` entry that sets `ConnectTimeout`, and each teammate quits and reopens Desktop afterward.